Support for `output-300k-2026-03-24`, the beta header that allows up to 300k output tokens on the Message Batches API, covers these Claude models, grouped by family:

- Opus: Claude Opus 5.5, Claude Opus 5, Claude Opus 4.8, Claude Opus 4.7, Claude Opus 4.6
- Sonnet: Claude Sonnet 5.5, Claude Sonnet 5, Claude Sonnet 4.6
- Haiku: Claude Haiku 5.5

The higher limit applies to batch requests and is separate from the output limit of the synchronous Messages API.